**Self-test: Go SDK basics for Claude Managed Agents**

Answer each question before reading the response beneath it.

**1. A teammate's install command stops at `anthropic-sdk-go`. What is missing?**
The `/v2` suffix. The full command is `go get github.com/anthropics/anthropic-sdk-go/v2`.

**2. Which import provides `WithAPIKey`?**
It lives in `github.com/anthropics/anthropic-sdk-go/v2/option`, the package for client options.

**3. This line contains no key. How can it authenticate?**

```go
client := anthropic.NewClient()
```

The client resolves credentials from its surroundings: the `ANTHROPIC_API_KEY` variable, the `ANTHROPIC_AUTH_TOKEN` variable, or a profile made by `ant auth login`. For local development this is the form to prefer, and keys should not be hardcoded.

**4. When is the following form justified?**

```go
client := anthropic.NewClient(
    option.WithAPIKey("your-api-key"),
)
```

Only when one particular key has to be injected into the client.

**5. Where on the client do you find agents and environments?**
Under `Beta`: `client.Beta.Agents` and `client.Beta.Environments`. Their parameter types are prefixed to match, for instance `anthropic.BetaEnvironmentNewParams`.

**6. A cloud environment should have limited networking while still permitting package managers and MCP servers. What value expresses that?**

```go
networking := anthropic.BetaCloudConfigParamsNetworkingUnion{
    OfLimited: &anthropic.BetaLimitedNetworkParams{
        AllowPackageManagers: anthropic.Bool(true),
        AllowMCPServers:      anthropic.Bool(true),
    },
}
```

`OfLimited` is the variant for limited networking. The two fields of `anthropic.BetaLimitedNetworkParams` are booleans, and `anthropic.Bool(true)` turns on the allowance that each one names.